Ravi coaches a youth swim club and pays for Claude Pro. He wants Claude to remember how he lays out weekly practice plans, and a friend mentioned that a switch has to be on first. He has been scrolling through menus without finding it.

What he wants is Claude Skills, packaged instructions that Claude applies automatically whenever a task matches them. Skills need the Code execution and file creation setting, since they run in Claude's secure sandboxed computing environment. On the Free, Pro, Max and Ultra plans, each user checks this for themselves: open Settings > Capabilities and confirm that Code execution and file creation is enabled.

Team and Enterprise plans work differently. There an organization Owner manages the setting in Organization settings > Plugins & skills, on the Policy tab. Ravi's plan is Pro, so Settings > Capabilities is the place he needs.